Serval, the service management platform powered by Claude and listed on Claude Marketplace, automates several kinds of work according to its listing. The named areas are employee requests, onboarding and offboarding, and just-in-time access. The listing closes that list with "and more," so these three areas are given as examples of what Serval automates and not as a complete set.